A touring stage manager carries an Android phone, her assistant has an iPhone, and both of them use a laptop in the production office between shows. They have been looking at Anthropic's agent that takes tasks by message, and they want to know what to install and on which device.

Claude Duet, which Anthropic offers as a research preview, is a standalone app for iOS and Android. Standalone means that it is its own app on the phone, separate from the Claude app, and both of their phones run a supported system. On a computer, Claude Duet can be opened on the web at claude.ai, so at the laptop they would use a browser. Access itself is through a waitlist for Claude Pro and Max subscribers in the US.